A second redirect URI is added to the identity provider application for Claude Desktop gateway single sign-on when two conditions hold together. The gateway configuration is managed from the Enterprise Admin Console, and developers also sign in to the LLM gateway from Claude Code in the terminal. In Microsoft Entra ID, this second URI comes in addition to the `http://127.0.0.1/callback` URI that Claude Desktop itself uses.